Marisol runs IT at a mid-sized engineering firm and is about to roll out the Claude for Office add-in. Her manager asks how they will decide which features staff get, and whether that answer can change depending on the document someone has open.

The setting that answers this is `access_policies`, the add-in's access-control mechanism going forward. It is configured with the claude-for-msft-365-install plugin in Anthropic's anthropics/financial-services repository on GitHub. Its value is a JSON list of statements, shaped like IAM policies, and each one either allows or denies an action. Together the statements decide which add-in features are available and under what conditions. A statement carries an `effect` and an `action`, plus an optional `resource` that names the documents it applies to:

```json
[
  { "effect": "deny", "action": "skills.authoring" }
]
```

The plugin's access-policies command walks an admin like Marisol through building this value.